**Q: I maintain a PHP app that talks to Claude through Anthropic's PHP SDK, and I want to move it to version 1. I looked through the GitHub repo for upgrade steps and came up empty. Am I missing something?**

You aren't missing anything, because the steps are published elsewhere. The upgrade to version 1 of the Anthropic PHP SDK (repository `anthropics/anthropic-sdk-php`) is documented in a migration guide in the Claude API docs. The repository's own migration note is a single pointer to that guide and has no upgrade steps in it. To move your PHP app to version 1, open the Claude API docs, find the migration guide, and follow it there.